A brewery runs its own copy of a label-copy generator and pays for the Claude calls. The Python developer has the brewery's OAuth access token from Linked billing (Claude Platform OAuth, a beta) and needs to know where it goes.

It is passed as `auth_token` when the Anthropic SDK client is built. A check comes first, because an SDK handed a null token might fall back to the developer's own credential and bill the developer:

```python
import anthropic

if not customer_access_token:
    raise RuntimeError("No token for this customer")

client = anthropic.Anthropic(auth_token=customer_access_token)

message = client.messages.create(
    model="claude-opus-5-6",
    max_tokens=1024,
    messages=[{"role": "user", "content": "Describe our autumn lager"}],
)

for block in message.content:
    if block.type == "text":
        print(block.text)
```

The token takes the place of the operator service account's credential and can bill only the brewery. `ANTHROPIC_API_KEY` should be unset wherever a customer's token is in use.